**Q: Shortest system prompt that still makes a workable agent?**

About 500 words, going by the length guidelines in plugin-dev's system prompt design guide (`system-prompt-design.md`, in the agent-development skill of the plugin-dev plugin for Claude Code). The guide calls this tier the "Minimum Viable Agent" and marks it "~500 words minimum". It expects four things in that space: a role description, 3 core responsibilities, a 5-step process and an output format. Quality standards and edge cases are not on the list for this tier; they first appear in the guide's next size up, the standard agent of about 1,000-2,000 words.